A rhythm game with real music and on-beat gameplay fitted to a generated level was a result that, by one customer's account, none of the other models it tested managed to produce. The game was built in Canva Code. The model that made it was Claude Fable 5.1, as stated in that customer's testimonial on the Claude Platform page from Anthropic.